**Q: I had a few feedback drafts Claude wrote that I never sent. Were they wiped when Claude Code dropped that feature?**

The removal left them in place. Claude-drafted feedback was removed from Claude Code on December 7, 2026, but your unsent drafts stay on disk as JSON files in this directory:

```
~/.claude/feedback/drafts/
```

They may not stay there for long. Claude Code's automatic cleanup can delete a draft once 30 days have passed since it was last saved. If your `cleanupPeriodDays` setting is shorter than that, deletion can come sooner. Copy any draft you want to keep to another location. To submit what a draft says, run `/feedback` at the Claude Code prompt and write the report yourself.